# Worked example: capturing whole API bodies from Claude Desktop on 3P

An administrator lists `rawApiBodies` in `otlpContentCapture`, so that Claude Desktop on third-party (3P) exports inference request and response bodies to the team's OpenTelemetry collector. Long bodies arrive incomplete.

**Why they are cut.** In the Claude and Code tabs, the export has a default ceiling of 61,440 characters for each captured model response, piece of tool content, request body, and response body. User prompts are exempt. A shortened body is marked on its body event: `body_truncated` is `"true"`, and `body_length` gives the original size in characters.

**Finding the number.** The administrator filters for events with `body_truncated` equal to `"true"` and takes the maximum `body_length`. Suppose it is 412,000.

**Choosing the limit.** The `otlpAttrMaxChars` key accepts any character count from 256 to 15,000,000, and the value should sit slightly above the maximum found:

```json
{
  "otlpEndpoint": "https://otel-collector.example.com:4318",
  "otlpContentCapture": ["rawApiBodies"],
  "otlpAttrMaxChars": 420000
}
```

**Checking downstream before deploying.** Two conditions have to hold first:

1. The collector's request size limit must be a few times the longest body, because several bodies can travel in a single export request. The units differ too. The key is measured in characters and the collector measures bytes, and a character can take up more than one byte, so a 412,000-character body may be larger than 412,000 bytes.
2. The backend behind the collector must accept attribute values of the new length, here 420,000 characters.

**What stays the same.** If the administrator later lists `toolDetails`, its `tool_input` attribute keeps its own smaller limits, which `otlpAttrMaxChars` doesn't alter.